Hana administers tools at a company where everyone logs in through single sign-on. She approved access for a scheduled bug-triage agent, yet every request that it makes comes back forbidden.

The Sentry triage quickstart in Anthropic's claude-quickstarts repository describes this case. The Claude Managed Agents vault sends its token as `Authorization: Bearer <token>`. According to the quickstart, Sentry's hosted MCP server reads `Bearer` as a token from its own OAuth flow, bound to the user who approved it and inheriting that user's standing in the org. SSO-enforced or otherwise policy-restricted organizations can reject such a token on every call.

The quickstart reports seeing this as 403s on Sentry's own org. Its advice is to assume any SSO org may behave this way until a manual run proves otherwise, so a team like Hana's should test with a manual run first.